Every expected answer in the test set for a beekeeping-log summarizer on the Claude API has been hand-checked. The harness runs cleanly, cost and latency are measured properly, and the grader agrees with the beekeepers. The developer assumes the eval is ready to pick between prompts.

Correctness alone does not make an eval useful for a decision. It also needs resolution, which is the ability to see an effect of the size being sought above run-to-run noise. He tests it at two points: before the first full pass, and again before round 1 of a hillclimb (repeated rounds of changing the prompt or configuration and re-scoring). The test compares the noise floor with the headroom and with the smallest improvement worth shipping. Timing matters because each round is paid, and learning after several rounds that the eval could never see the gain is the expensive route.